# How Claude coordinates work across Microsoft 365 apps

Claude for Microsoft 365 is a set of four add-ins: Claude for Excel, Claude for PowerPoint, Claude for Word and Claude for Outlook. In cross-app mode, Claude coordinates between them, so it can read from one app and make changes in another within a single conversation. The user is spared from switching apps and supplying the same background again each time. The mode needs a paid plan (Pro, Max, Team or Enterprise) and a direct Claude account sign-in.

Coordination is automatic. When a request involves several files or apps, Claude uses the add-ins to read from and write directly to open workbooks, presentations, documents and email threads, while the user stays in one place. Only what is currently open is within reach. Claude cannot create, open, close or switch files directly.

Common tasks between Excel, PowerPoint and Word include these:

- Pulling numbers from an Excel model into a PowerPoint slide or a Word memo.
- Updating a PowerPoint chart with the latest figures from Excel.
- Populating a spreadsheet from the content of a presentation.
- Summarizing a Word document into slides.
- Drafting a Word memo from the data in an Excel workbook.

Relevant context travels with the task, and nothing has to be copied and pasted. Someone who has been building a financial model in Excel can ask for a summary deck or an investment memo, and Claude already understands the model's structure and key outputs without a second explanation.